Staff at a community theater send their volunteer developer, Owen, all sorts of requests: find a free rehearsal room, work out who still owes a costume deposit, compare two seating plans. He keeps scripting a fixed sequence for each one, and the next request never matches anything he has written.

With the Claude API, this situation calls for an agent. In an agent, Claude receives a set of basic tools and is expected to formulate its own plan for using them to complete a task. The developer doesn't know exactly which tasks will arrive, so the system has to be more adaptive than a workflow, which is a predefined series of calls to Claude.

Owen stops scripting sequences and supplies basic tools for reading the calendar and searching the records. Claude decides how to combine them. He should expect less predictable behavior than a workflow gives.